# Test plan: five fixtures for a Compliance API Activity Feed parser

A parser for `GET /v1/compliance/activities` receives Activity objects in the response's `data` array. Every one carries a unique string `id`, an RFC 3339 `created_at` giving the moment of the activity, a string `type`, an `actor`, and extra fields that depend on the type, such as `claude_chat_id` or `claude_file_id`. The `actor` is a discriminated union, meaning that `actor.type` decides which sibling fields exist. These fixtures exercise the cases that a single happy-path sample misses.

| Fixture | Input | Expected result |
| --- | --- | --- |
| No organization | `organization_id` and `organization_uuid` both `null` | Accepted. Both are string or null, and events not tied to an organization, such as activities that belong to an account, have `null`. On a copy of an activity, they identify the receiving organization. |
| Before sign-in | `sso_login_initiated` with `unauthenticated_user_actor` | Reads `unauthenticated_email_address`, `ip_address`, `user_agent`. The fields `email_address` and `user_id` belong to `user_actor`, which is a signed-in claude.ai or Claude Console user, or a process Anthropic runs on that user's behalf. |
| Null email | `anthropic_actor` | Accepted. Anthropic acted on the organization, and `email_address` is always `null` because operators are not represented by individual email. The field only mirrors the `user_actor` shape. |
| Directory push | `scim_directory_sync_actor` with `idp_connection_type` set to `OktaSCIMV2`, `AzureSCIMV2`, or `null` | Accepted in all three variants, keeping `workos_event_id` and `directory_id`. |
| Future values | Unknown `type`, unknown `actor.type`, one unexpected field | Both values pass through and the field is ignored. |

The last fixture protects against breakage when new activity types ship. A parser that validates `type` against a closed list fails it, while one that treats the value as an open string passes.